An agent loop, a layer that executes tools, a sandbox and a runtime: building these four pieces is the work that stands between a developer and a home-made autonomous Claude agent. A workload that should involve as little infrastructure as possible can skip all four by using a fully managed environment. On Claude Platform, the beta product that takes over this work is Claude Managed Agents.